**The Claude Cookbook's 2024 vision recipes**

"Getting started - how to pass images into Claude" teaches passing images to the Claude API. "How to transcribe documents with Claude" extracts and structures unstructured text from images and PDFs. "Working with charts, graphs, and slide decks" draws insights from those visual materials. These three Claude Cookbook recipes are dated March 2024. "Using vision with tools", from May 2024, pairs Claude's vision with tools to extract structured data from images like nutrition labels.